**Worked example: three image slots, one photo**

This case comes from the gotchas file of social-content-engine, a skill in Anthropic's small-business plugin that generates Canva designs for social posts.

An owner's brief includes one product photo, and the post uses a carousel template with three image slots. According to the file, multi-image social templates such as Instagram carousels and product grids can have 3+ image slots. Email rows never raise the problem, because the skill does not send them to Canva at all.

*The wrong path.* The asset manifest, the list of what each design needs, gets one row for the whole design: "Carousel — needs Hero_Image". The photo is uploaded and the design is generated. Slide 1 is populated, while slides 2-3 show identical generic landscapes, because Canva silently fills empty slots with its stock graphic of clouds and green hills. The design looks complete until the owner opens it.

*The right path.* Claude is told to build the manifest slot by slot and to raise the shortfall explicitly:

```
The "3-product carousel" template has 3 image slots. The brief gave me
1 photo. How should I fill the other 2?

1. Reuse the same photo across all 3 slots
2. I'll send you 2 more photos
3. Pick a single-image template
```

Nothing is generated until the owner has picked an option.

The skill asks before generating at an earlier stage too, when the owner approves the content calendar. The file calls that calendar checkpoint the cheapest place to catch misalignment: producing 10+ Canva designs consumes API calls, time and user attention, and the work is thrown away if the dates or channels are wrong or the owner changes their mind about a theme.